Amazon Bedrock is the only partner-operated cloud platform that offers Claude Managed Agents. AWS bills the sessions that run there, and the rates Anthropic publishes for Claude Managed Agents, such as $0.08 USD per session-hour of runtime, don't apply to them. Claude Platform on AWS is treated differently from Bedrock: there, session token and runtime charges convert to Claude Consumption Units at the standard rate.